**Field guide: reading an `mcp_oauth` credential in a Claude Managed Agents vault**

An MCP server that uses OAuth is authenticated through a vault credential, a record that Anthropic stores and applies on the agent's behalf. Its outer object has two keys, `display_name` (for example `"Notion (workspace-foo)"`) and `auth`. Inside `auth` are `type: "mcp_oauth"`, `mcp_server_url` (such as `https://mcp.notion.com/mcp`), `access_token`, `expires_at` (a timestamp like `2026-04-02T14:00:00Z`), and a nested `refresh` object.

Where do the token values come from? You obtain the first access token and refresh token yourself. The method varies by MCP server, so check its documentation, then store both in the credential.

The `refresh` object holds `refresh_token`, `client_id`, `token_endpoint` and `token_endpoint_auth`. Its presence is what turns on auto-refresh, and `token_endpoint` (for Notion, `https://api.notion.com/v1/oauth/token`) is the address to which Anthropic posts the `refresh_token` grant.

`token_endpoint_auth` is a discriminated union, selected by `type`, describing how your OAuth client proves itself at that endpoint:

```json
{ "type": "none" }
```
Choose this for a public client with no secret.

```json
{ "type": "client_secret_basic", "client_secret": "..." }
```
Choose this for a confidential client whose secret travels by HTTP Basic auth.

```json
{ "type": "client_secret_post", "client_secret": "..." }
```
Choose this for a confidential client whose secret goes in the request body.

Some servers hand out an access token with no way to refresh it. In that case, leave `refresh` out altogether. The credential works until the token expires, and after that the agent no longer has access to the server.